Replacing assistant prefill is one of the changes for Messages API code moving to Claude Haiku 5.5 from any earlier Haiku model. Prefill means that the final entry in `messages` is an assistant turn which the model is expected to continue. For Claude Haiku 5.5, the final entry should be a user turn. Requests that already finish on a user turn need no edit for this item.

```json
{
  "model": "claude-haiku-5-5",
  "max_tokens": 16000,
  "messages": [{ "role": "user", "content": "List three taglines." }]
}
```